Five minutes is the lifespan that the Claude Academy course "Claude with Google Cloud's Vertex AI" gives for saved processing work before it is gone. Because of this short window, reuse suits requests that repeat the same content within a short timeframe, such as quick follow-ups in a conversation or successive questions about one document. The limit belongs to Claude's prompt cache, the store behind the prompt caching feature.